`text_delta` is the delta type that carries a piece of response text in a Claude API stream. In the TypeScript SDK it appears inside an event whose `type` is `"content_block_delta"`, and the text itself sits in `event.delta.text`. Check both types before writing the value.

```typescript
// stream comes from client.messages.stream(...)
for await (const event of stream) {
  if (
    event.type === "content_block_delta" &&
    event.delta.type === "text_delta"
  ) {
    process.stdout.write(event.delta.text);
  }
}
```